**Content block delta types in Claude API streaming**

Content block deltas are the incremental updates to a content block in a streamed Claude API response. The evaluation set of the Claude Cookbook guide "Retrieval augmented generation" (July 2, 2024) describes two types. Text deltas carry updates to text content in a `text` field. Input JSON deltas carry updates to JSON input in a `partial_json` field.